A supervising attorney at a consumer protection clinic cares most that clients can understand what the clinic sends them. Hearing that the skill for simply worded letters was retired, he worries that drafts will now arrive full of legal terms.

The requirement survived the change. In the legal-clinic plugin of Anthropic's claude-for-legal repository, the deprecated `plain-language-letters` skill was split during the v2 rebuild into `/client-letter`, for routine correspondence, and `/status client`, for substantive status updates. Both replacements apply the plain-language standards, which cover reading level and call for no jargon. Those standards are set out in the file CLAUDE.md, so that is where he can read them. Whether a student drafts an appointment confirmation with `/client-letter [type]` or a fuller update with `/status client`, the same standards apply.